The confidence scoring methodology is a reference file in the guideline-generation skill of Brand Voice, a Tribe AI plugin for Claude Cowork kept in the anthropics/knowledge-work-plugins repository on GitHub. It sets out how to assign and interpret confidence scores for the brand guidelines that the plugin generates. Each section of a generated guideline receives one of three levels: High, Medium or Low. The file lives at `partner-built/brand-voice/skills/guideline-generation/references/confidence-scoring.md`.